Students using Liam's tutoring app often press the stop button mid-answer, and the saved history fills with replies that break off halfway through a word. His workaround checks whether the text ends in punctuation.

The TypeScript Agent SDK flags these replies directly. On an `SDKAssistantMessage`, the `aborted` field is `true` when an interrupt or abort truncated the message before the stream completed. Such a message has no `stop_reason`, and its content may end mid-word. On normally completed messages the field is absent rather than `false`.

```typescript
if (message.type === "assistant" && message.aborted) {
  console.log("Incomplete reply:", message.uuid);
}
```

Liam can drop the punctuation check and mark those entries as incomplete. The `aborted` field requires Agent SDK v0.3.214 or later.